Narration, animations, mermaid diagrams, LaTeX maths and "precisely composed code walkthroughs" are the elements of a Scrimba video explainer, as its Claude marketplace listing describes them. Such a video is generated instantly, and scrimba.com renders it live. The component that creates it is called `explain`, and it comes as part of the Explain by Scrimba plugin.